**`platform_workspace_updated`**

The activity type `platform_workspace_updated` in the Claude Compliance API records that a workspace was updated. In responses from `GET /v1/compliance/activities` it is represented by the `PlatformWorkspaceUpdated` object, whose optional `type` field defaults to `platform_workspace_updated`. The object gives the tagged ID of the updated workspace in `workspace_id`, and an optional `updates` array describes which workspace fields changed.